The Enterprise AI Transformation Guide from Anthropic says that different audiences inside a company need dramatically different AI learning journeys. Executives, it says, do not need to master prompt engineering. What they need is strategic context, so that they can make sound investment decisions and understand competitive implications. Managers are described as occupying "the critical middle ground," where they translate strategy into daily practice.